**Asking Claude which lens took the shot**

*Photography app. My JPEGs carry camera model, lens and exposure in their metadata. I assumed Claude Opus 5.6 gets the whole file, tags and all, but it doesn't seem to know them.*

It doesn't get them. Claude neither parses nor receives any metadata from the images passed to it, and that goes for Claude Opus 5.6 like any other Claude model. Extract the values in your application and send them as text. This Python example for the Messages API assumes `photo_data` is the base64-encoded JPEG:

```python
content = [
    {"type": "image", "source": {
        "type": "base64",
        "media_type": "image/jpeg",
        "data": photo_data,
    }},
    {"type": "text", "text": "Shot at 50mm, f/1.8. Critique the focus."},
]
```